**Where `BUNDLE_ID` comes from**

Renaming a Claude Tag bundle or adding a credential to it requires a URL such as `/v1/organizations/claude_tag/bundles/$BUNDLE_ID`. The value for `BUNDLE_ID` looks like `capp_011CZkZjLP1cWxj5EtMmdgbq`, and it is the `id` field in the response to `POST /v1/organizations/claude_tag/bundles`. That response also carries `display_name`, `description`, `instructions`, `created_at` and `updated_at`, and it is marked `"type": "bundle"`. This is the bundle object of the Claude Tag API, a beta available to organizations on a Claude Enterprise plan.